Irrigation commands in a greenhouse app keep failing because `claude-opus-5-6` sometimes fills the zone number as `"3"` instead of `3`. The developer has wrapped the function in casting code and retries.

Strict tool use on the Claude API addresses the problem at its origin. When a tool definition carries `strict: true`, the API compiles that tool's `input_schema` into a grammar, through the same pipeline that structured outputs (validated JSON responses) uses. Parameters are guaranteed type-safe when the stop reason is `tool_use`. The tool definition in Python looks like this:

```python
tools = [
    {
        "name": "water_zone",
        "strict": True,
        "input_schema": {
            "type": "object",
            "properties": {"zone": {"type": "integer"}},
            "required": ["zone"],
            "additionalProperties": False,
        },
    }
]
```

Compilation also involves caching: the tool schema is kept for up to 24 hours since last use, and it must not contain protected health information.